A bucket in `europe-west4` is what EU multi-region endpoints require when a platform serves Claude on Google Cloud with Enterprise Frontier Safeguards (EFS), in beta. US multi-region endpoints call for `us-west3`, and Global endpoints call for `us-east4`. Using all three groups therefore takes three separate buckets. Regional endpoints need a talk with the Anthropic account team beforehand. EFS calls each endpoint group a region, and names them `eu`, `us` and `global` respectively.